**`disableMultiAccount` in Claude Duet for Mac**

`disableMultiAccount` is a key for the configuration profile that manages Claude Duet for Mac under the preference domain `com.anthropic.aibo.macOS`. Set to `true`, it allows one account at a time. It also removes the other accounts from the Mac. The value counts only when the profile enforces it, and sign-in limits apply the next time the app opens. Organizations can run the Mac app on Team plans, and on Enterprise plans in the private beta.